"Putting It All Together" is a lesson in AI Fluency for Creative Work, a course on Claude Academy. It has two main parts: a 12-minute video and an exercise titled "Your Personal AI Use Policy". The video walks through the course's full analytical flow using one illustrator's work, and the exercise has learners assemble what they have built into a single policy on how they use AI in their own creative practice.